Figma Make is a Figma product, powered by Claude, that creates interactive prototypes or apps. It accepts two kinds of starting point: a typed prompt describing what the user wants, or mockups copied over from Figma Design. According to Anthropic's case study on Figma, Claude transforms either input into a fully functional prototype with complex logic, animations and responsive behaviors.